A Console Admin API key is the credential for the beta Safety Cases API on Claude Platform. An organization admin creates it, with the Compliance API turned on, and there are no scopes to select. Each such key made while the Safety Cases API is available to the organization receives access to it. The key also keeps all its usual admin abilities, such as managing workspaces. For these reasons, restrict who can create and hold Console Admin API keys, and delete the ones you don't need.